Complaints reporting schemes are the means by which legal powers are used to protect Australians across most online services and platforms. The word "most" matters, since the description does not extend to every service. The body that runs these schemes and holds the powers, as Anthropic explains to Claude users in Australia, is the country's independent online safety regulator, the eSafety Commissioner.